On Claude Models on Google Cloud (Anthropic managed), the self-hosted sandbox worker for Claude Managed Agents (beta) is code you author. It authenticates with Google Cloud credentials rather than the environment key. For custom tools, which are tools your own code runs, have this worker return the result of every call as a `user.custom_tool_result` event.